Support assistants receive different classifications on Claude Platform depending on how far end customers can take them. The non-promptable version answers only from the developer's help content and declines everything else. The promptable version also lets end customers have it write code or an essay. Promptable and non-promptable are the platform's two classes of offering, and what end customers can do decides between them, so the name "support assistant" alone does not give the answer.